**Choosing the JWKS mode for an EKS cluster**

An EKS cluster's OIDC issuer signs the service-account tokens projected into pods, and its JSON Web Key Set (JWKS) endpoint is public. That public endpoint decides how the cluster is registered for Claude API Workload Identity Federation: the federation issuer sets `jwks.type` to `discovery`. For a production cluster in `us-west-2`, the issuer values look like this:

```json
{"name": "prod-eks-uswest2", "issuer_url": "https://oidc.eks.us-west-2.amazonaws.com/id/6FA42E7BFDE8549CB...", "jwks": {"type": "discovery"}}
```